Dynatrace observability skills are part of the Dynatrace plugin for Claude Code. They cover five areas: DQL query patterns, application and infrastructure monitoring, log analysis, problem investigation and incident response workflows. The plugin's Claude marketplace listing presents these skills together with the Dynatrace MCP server, which gives live access to the platform.